Ben operates two food trucks and finds generic reports frustrating. He sorts expenses his own way, cares about certain warning signs more than others, and knows which catering clients pay late. He would like Claude's output to reflect that.

Customizing the Claude for Small Business plugin tailors its skills, the instruction sets behind each workflow. Afterward, /monday-brief leads with what matters most for his business. The /close-month skill follows his category conventions and the flags he cares about. The /plan-payroll skill knows his team and how each customer pays.

One way to make a change is to correct a skill, such as telling /monday-brief what to lead with, and ask Claude to add the change to the plugin. Ben saves the plugin again when Claude shows the updated version, and the next run uses it.